After pushing a fixed list of MCP servers to the Macs of a design agency through Jamf, an administrator wants proof that the lockdown took hold. She sits at one managed machine and runs a Claude Code command:

```
claude mcp list
```

If `managed-mcp.json`, the file that gives administrators exclusive control over MCP servers, is in effect, the output shows only the servers in that file, plus any provided through the `managedMcpServers` managed setting.

On this Mac, a designer's personal server still shows up. That result means Claude Code isn't reading the file at all. The two things to check are the file's path, which on macOS must be `/Library/Application Support/ClaudeCode/managed-mcp.json`, and the permissions on its parent directories. Once the file is readable in the right place, running the command again should show only the managed servers.